**Showing latency in seconds and cost in dollars**

A report from `/claude-api hillclimb`, the loop that tunes a Claude-powered app against a fixed eval, can be told that `latency_s` is labelled "Latency" with unit `s` and that `cost_usd` is labelled "Cost" with unit `$`. Each such definition is an object with `id`, `label` and `unit`, placed in `perf_fields` inside `_state.json`. Rates for a particular model are declared beside it: `{"my-custom-model": {"in": 2.0, "out": 8.0}}` sets input and output rates under the `prices` key. Both keys can be left out.